**Q: Am I right that the action that gates plugin changes in anthropics/claude-plugins-community can run read-only, without an API key?**

Yes. The gate is the `validate-plugins` composite action, one of three plugin marketplace CI actions in that repository's `.github/actions` directory. The only permission it needs is `contents: read`, and it takes no secret at all.

Its job has two parts. It checks a set of invariants numbered I1–I11, and it runs this command on the marketplace and on the plugins that changed:

```bash
claude plugin validate
```

Of the three actions, `bump-plugin-shas` is the one that needs write permissions, and `scan-plugins` is the one that uses a secret. The repository that hosts them is marked deprecated in its README and is due to be archived, then deleted.